Location decides whether device-deployed policy governs a session in Cowork, the Claude Desktop app's tab for agentic work that runs on Claude Code. If the work happens remotely, it runs on a VM that Anthropic manages, and files an administrator placed on the device are absent there. The policy is enforced only where it has been deployed, meaning the place where the session itself runs. This rule describes the Claude Code managed settings file, including any `availableModels` allowlist of permitted models inside it.